**Enrollment URLs expire**

A link created with the beta endpoint `POST /v1/user_profiles/{user_profile_id}/enrollment_url` does not stay valid indefinitely. The response, a `BetaUserProfileEnrollmentURL` object, pairs its `url` with a timestamp written in RFC 3339 date-time format, such as `2026-03-15T10:15:00Z`. Validity ends at that timestamp, which is stored in the field `expires_at`. Enrollment URLs send a user profile's end customer to the Verification Portal from Claude Platform on AWS; an action URL is what to create on the Claude API.